**`utils.agent_visualizer` helpers inside `send_query`**

`utils.agent_visualizer` supplies shared visualization utilities for Claude Cookbook agents built on the Python Claude Agent SDK. The `send_query` function in `observability_agent/agent.py`, from the notebook "The observability agent" (September 12, 2025), imports and uses three of them internally:

- `reset_activity_context()` runs automatically when each query starts.
- `print_activity()` gives real-time feedback while the agent works.
- `display_agent_response()` renders the final result, and the `display_result` parameter controls it.